**Decision guide: which claude-api command to run**

The claude-api skill in Claude Code offers three commands for lowering the cost of Claude applications. Anthropic's September 2026 article "Reducing cost and improving performance with Claude Platform" matches each to a situation.

**You have just migrated to a frontier Claude model.** Anthropic suggests starting here:

```
/claude-api prompt-audit
```

It scans the prompts, skills and tool descriptions in the working directory and removes common anti-patterns, meaning instructions that hobble frontier models. The files can be application code that calls the Claude API or Claude Code's own configuration, such as CLAUDE.md and skills.

**Your application uses the Claude API and you want a cost audit.**

```
/claude-api cost-optimize
```

Its profiling depends on what data exists. With a Claude Admin API key, it draws on the organization's usage and cost reports. If the application logs the usage object from each API response, it can read that. Without either, it estimates spend from the request-building code. It then ranks savings, beginning with prompt caching, trimming each request's contents (a prompt-audit is part of this), bounding output and batching unattended work. An evaluation is optional; supplying one adds a cost and performance comparison across effort levels and model choices.

**You have an evaluation and want an iterative search over cost and performance.**

```
/claude-api hillclimb
```

This command works from the evaluation you give it, splitting it into train and test sets and scoring its final configuration on the held-out test set.